A nightly job at a solar installer already collects the stream of Claude Enterprise activity events. Now the developer wants the job to fetch the design team's conversations and uploaded files as well, and the existing key cannot read them.

The Compliance API separates these two kinds of data. On an Enterprise Admin API key, `read:compliance_activities` reads the Activity Feed. Content and records about users need `read:compliance_user_data`, which covers:

- chats, files, projects and artifacts
- session transcripts
- organization users and group members
- user preferences (in beta)

A job that reads both events and conversations needs a key holding both scopes. An organization owner can select the pair on a key for their own organization. Either scope works only while the Compliance API is on, so that setting matters as much as the scopes on the key.